**Opening the Connectors Directory from a Claude chat**

*Q: mid-conversation in Claude. how do I see which apps I can connect without digging around?*

The Connectors Directory, which lists the apps and services Claude can link to, opens from the chat itself:

1. Click the "+" button in the lower left corner of the chat. Typing "/" opens the same menu.
2. Hover over "Connectors."
3. Choose "Manage connectors."
4. Click the "+" button next to Connectors.

A Connectors modal then appears, where you can look through the available connectors by category or scroll the complete list. The directory can be browsed on Claude, Claude Desktop and Claude for iOS/Android.